**Worked example: reaching another participant's video in the Zoom Video SDK for Linux**

Suppose a bot built on the Zoom Video SDK for Linux has to receive the video of the other people in a session. The path runs through four levels of the SDK's object hierarchy, as laid out in the Zoom plugin's video-sdk skill.

The bot already holds Level 1, the initialized `IZoomVideoSDK` singleton, in `video_sdk_obj`. It describes the session with a `ZoomVideoSDKSessionContext`, which carries `sessionName`, `userName` and a JWT `token`. Passing that context to `joinSession` joins or creates the session and returns an `IZoomVideoSDKSession*`.

```cpp
ZoomVideoSDKSessionContext ctx;
ctx.sessionName = "my-session";
ctx.userName = "Bot";
ctx.token = "jwt-token";

IZoomVideoSDKSession* session = video_sdk_obj->joinSession(ctx);
IVideoSDKVector<IZoomVideoSDKUser*>* remote = session->getRemoteUsers();
```

The session object is the session info branch of Level 2, which `getSessionInfo` also returns. From it the bot steps to Level 3, the `IZoomVideoSDKUser` objects. `getRemoteUsers()` suits this job because it excludes the bot itself. `getAllUsers()` would return the same vector type with self included, and `getMyself()` would return only the current user.

Level 4 is each user's `IZoomVideoSDKRawDataPipe`, available through `GetVideoPipe` or `GetSharePipe`. The bot subscribes to `GetVideoPipe()` of the user whose video it wants.

`IZoomVideoSDKVideoHelper`, on the other Level 2 branch, is the wrong tool for this job. Feature helpers govern only the local user's streams and actions, so its methods concern the bot's own camera: `startVideo()`, `stopVideo()`, `getCameraList()`, `selectCamera(deviceID)` and `rotateMyVideo()`, which accepts 0, 90, 180 or 270.